Sumble's listing in the Claude marketplace names 23 tools. Most are named for organizations, technologies, lists, jobs or people, in line with Sumble's purpose of researching companies from Claude. Five others complete the set: `GetAccountInformation`, `GetMyCompanyProfile`, `LogOut`, `Query` and `ListTables`. The listing gives these five by name and does not describe them individually.